The grow-pipeline skill in Anthropic's small-business plugin treats its named connectors as tested paths, not a limit. If the owner wants the flow to use a tool that is not connected or listed, Claude offers `build-connector`. That skill checks the connector directory first and otherwise connects through Zapier, never hand-building against a raw API. After the connection exists, the tool works in grow-pipeline like any other optional connector, subject to the same approval gates.